To save usage while a user is away, Claude Code watches for a run of turns that background tasks started. Once 8 such turns occur consecutively, it shows prompt suggestions less often until the user returns. Anthropic made this change in Claude Code 2.1.349, and it applies in three places: VS Code, the desktop app and cloud sessions.